# Design note: a per-connector role access report

**Goal.** Produce a table of what every RBAC Role in a Claude Enterprise organization grants for a given Connector, using the beta Connectors API.

**Data source.** The report reads `GET /v1/organizations/connectors/{connector_id}/rbac_roles`, the List Connector RBAC Roles endpoint. One call covers one Connector, identified in the path by its `mcpsrv_`-prefixed ID, so a report on several connectors runs the procedure once per ID. The base request is:

```bash
curl https://api.anthropic.com/v1/organizations/connectors/$CONNECTOR_ID/rbac_roles \
    -H 'anthropic-version: 2026-10-21' \
    -H 'anthropic-beta: ce-connectors-2026-09-16' \
    -H "Authorization: Bearer $ANTHROPIC_API_KEY"
```

**Paging.** The default page holds 20 entries and `limit` ranges from 1 to 100. The report appends `?limit=100` to the URL to keep the number of requests low. After each response it inspects `next_page`: a string is passed back as the `page` query parameter, treated as an opaque cursor, and null leaves no cursor to follow, which ends the loop.

**Role names.** The endpoint identifies a role only by `rbac_role_id`. A readable table needs a second lookup, the Get RBAC Role endpoint, which supplies `display_name` and needs its own scopes in addition to whatever scope authorized the list call.

**Undetermined access.** The report gives `permission: "unknown"` its own label and never folds it into `blocked`, the value for a role that does not grant the connector. The endpoint returns `unknown` in two situations: the role holds more permissions than the endpoint reads, or the role was no longer found at the moment its permissions were read. In both, the role's access has not been established, so the row is marked for follow-up rather than counted as denied.